Two kinds of access are needed by whoever links a self-hosted GitHub Enterprise Server instance to Claude Code on a Team or Enterprise plan. On the GitHub side, that person must be allowed to create GitHub Apps on the instance. On the Claude side, the person must hold either the Owner or the Primary Owner role in the organization.